The setup step of the Claude Cookbook guide "Summarization with Claude" (August 7, 2024) has two requirements: a Claude API key and a set of Python packages. One command installs all eight packages, including `anthropic` for calling Claude and `pypdf` for reading PDF files:

```
%pip install anthropic pypdf pandas matplotlib numpy rouge-score nltk seaborn --quiet
```

With the packages installed, the API key is used to create the `anthropic` client.